**Looking for the MCP connector control after disabling image links**

Disabling image and PDF links for an organization is one action, and adjusting the MCP connector is another. The same holds for web fetch and web search, which have controls distinct from **Allow images and PDFs by URL**. An admin who needs to review all four does not have to hunt across the Claude Console, because they sit together on the **Capabilities** page.